# Briefing: what Claude Code 2.1.346 reports to monitoring systems

**For:** teams that watch Claude Code through traces, gateways or runner metrics.

**Action item.** OpenTelemetry is the format in which Claude Code exports traces, and a span is one recorded operation in a trace. In 2.1.346, failed turns carry the status error. Anthropic's changelog advises checking any dashboards and alerts that count that status. Spans also gained `error.type`, request settings and tool names.

**New and changed trace variables.** `OTEL_LOG_SYSTEM_PROMPTS` is new and off by default. It places custom and appended system prompts on trace spans in terminal and SDK sessions. The existing `OTEL_LOG_TOOL_DETAILS` was changed so that it also records on spans the names of the tools offered to the model.

**Gateway traffic.** When requests pass through an LLM gateway, `metadata.user_id` now includes `cc_entrypoint`, which is the name of the Claude Code app in use. Setting `CLAUDE_CODE_ATTRIBUTION_HEADER=0` leaves it out.

**Self-hosted runner.** The release made four additions for operators of the runner:

- A warning is logged daily, beginning 30 days before the environment secret expires.
- A metric gives the secret's expiry time.
- Each runner's `/metrics` now includes `claude_code_self_hosted_runner_session_queue_wait_seconds`, which shows how long sessions waited for a runner.
- A log line explains what to do when a session can't start because git has no credentials.

System prompts reach spans only when the new variable is turned on, while `cc_entrypoint` is included in gateway requests unless it is turned off.